Matthew Mazzanti and Hannah Glaser of Carta Healthcare each offered advice to AI teams in Anthropic's April 8, 2026 article. Mazzanti said: "Build your evaluation framework early, make it granular, and design it to isolate variables. Skip this, and you'll spend more time debugging than building." With such a framework, he said, underperformance can be traced to a specific prompt, a context issue or a retrieval gap rather than an aggregate score. Glaser advised starting by asking whether you are giving the model what it needs to reason, or asking it to figure things out from whatever is available.